**The Circleback connector for Claude only has tools for meetings and transcripts, right?**

No, meetings and transcripts account for just four of its nine tools. A tool here is a named action that the connector, which brings Circleback context into Claude, makes available. The Claude marketplace listing for Circleback names these four for meetings and transcripts: `SearchMeetings`, `SearchTranscripts`, `GetTranscriptsForMeetings` and `ReadMeetings`. The other five are `FindProfiles`, `FindDomains`, `SearchCalendarEvents`, `SearchEmails` and `SearchSupportArticles`. Sorted by the verb that starts each name, five of the nine Circleback tools begin with Search, two with Find, one with Get and one with Read. That wider set fits the listing's description, which covers calendar events, emails, people and companies alongside meeting notes and transcripts.